Structured outputs support six Claude 4-series models. Four are Opus models: `claude-opus-4-8`, `claude-opus-4-7`, `claude-opus-4-6` and `claude-opus-4-5-20251101`. The remaining two are `claude-sonnet-4-6` and `claude-haiku-4-5-20251001`. The feature makes responses on Claude Platform follow a schema set by the developer, and separate guidance covers its use on Claude 5.5 and earlier models.